**Don't filter the assistant turn before resending it**

Code that rebuilds a conversation for Claude Fable 5.2 might be tempted to strip blocks that look empty or that the interface doesn't display. Leave them in, and leave them unedited. On each turn of a Messages API conversation with `claude-fable-5-2`, and in each round of a tool-use loop when the tool results are submitted, the request should carry the model's earlier `thinking` blocks exactly as they arrived, whether or not they contain text.